A junior associate is about to forward a list of renewal dates to the finance team and wonders whether the lines at the top and bottom can be treated as boilerplate. The list is a deadline report from the portfolio skill in the ip-legal plugin of Anthropic's claude-for-legal repository, and the skill requires both lines on every report.

At the top, it tells Claude to prepend the work-product header defined in the Outputs section of `~/.claude/plugins/config/claude-for-legal/ip-legal/CLAUDE.md`. At the bottom, it tells Claude to close with this caveat: "Computed from portfolio register. Verify each deadline against the USPTO/WIPO/registry of record before filing or paying."

The caveat is there because computed deadlines are reference only, and, in the skill's words, "A docketed-but-wrong deadline creates false confidence". Before finance pays anything, someone checks each date with the registry.